A sales operations analyst has inherited a Zoom bot that listens on two ports. She has to point the chatbot's events at one address and run the authorization step against one address, and she can't tell which goes where.

The app follows the Zoom Rivet multi-client pattern from the Zoom plugin's rivet-sdk skill, in Anthropic's knowledge-work-plugins repository. Its operational notes assign each job to a port: subscribe chatbot events to the `CHATBOT_PORT` endpoint, and complete the Team Chat OAuth install flow against `TEAMCHAT_PORT`.

The assignment matches how the clients are built. `CHATBOT_PORT` is the port given to `ChatbotClient`, which handles slash commands; it is read from `RIVET_CHATBOT_PORT` and falls back to 4001. `TEAMCHAT_PORT` is the port given to `TeamChatClient`, the only client with `installerOptions`; it is read from `RIVET_TEAMCHAT_PORT` and falls back to 4002. With the fallbacks, events go to 4001 and the install runs against 4002.